**Decision guide: the Sales plugin in Claude Cowork**

The Sales plugin for Claude Cowork bundles 8 skills covering account research, call prep, pipeline review and account health. Skills such as `/call-summary` are named with a leading slash. This guide covers two of them and the case where the plugin is unavailable.

**You want to know what customers are saying across many calls.** Use `/call-summary`. It is one of the plugin's voice-of-customer skills, already structured to read a folder of call transcripts and roll them up into named themes, each with counts and quotes.

**You want to know how an account is doing.** Use `/pipeline-review`. It scores account health from four inputs: usage, tickets, NPS and the success plan.

**Your admin manages plugins and Sales is not available yet.** Skip it. Extracting themes from call transcripts needs nothing from the plugin. You can point Cowork at a folder of transcripts and ask in a plain prompt for the themes, counts and quotes.

**The stock skill is close to what your team wants but not exact.** Customize it. A plugin skill is a starting point, meant to absorb your own practices and expertise. After working through a themes task and giving feedback, tell Cowork:

```
Make what we've done in this task so far into a skill, or edit the /call-summary skill with my feedback.
```

The wording covers both routes: a new skill built from the task you just did, or an edit to the existing `/call-summary`. It takes a few minutes of conversation, and from then on the skill runs with your standards.